**Thinking blocks are what's bloating my transcript. Is clearing limited to tool results?**

*Everything I've tried so far only drops tool output.*

Context editing on the Claude API (beta `context-management-2025-06-27`, called via `client.beta.messages.*`) offers two strategy types for `context_management.edits`:

| Strategy type | What it clears |
|---|---|
| `clear_tool_uses_20250919` | Old tool results |
| `clear_thinking_20251015` | Thinking blocks |

You want the second one. The first has an optional setting, `clear_tool_inputs: true`, which also clears the tool_use params, meaning the arguments Claude passed when calling the tool. Both strategies remove content instead of summarizing it. If you use the tool-result strategy with Claude Opus 5.6 or Claude Sonnet 5.6, note that those models get no warning before results are cleared.